**We have negligence counts in both California and New York. What element lists would the claude-for-legal claim-chart skill start from?**

The baseline in the claim-chart skill, part of Anthropic's claude-for-legal repository, has four elements: duty, breach, causation and damages, drawn from Restatement (Second) of Torts § 281. Each of your two states then has its own formulation based on a pattern instruction. For California, the skill follows CACI No. 400, and it brings in negligence per se under CACI 418 when that applies. For New York, it uses the PJI 2:10 formulation, which the skill notes has slightly different language on proximate cause.